An advisor at a boutique firm wants to show what buyers paid for businesses like his client's, without a list of loosely related tech deals. In the IB/M&A reference of S&P Global's tear-sheet skill (GitHub repository anthropics/financial-services), the query for comparable, or precedent, transactions runs when data permits. Claude is told to search by the specific industry found in the profile query, for example "cloud observability software M&A transactions" rather than "technology M&A". If the user specified comps, Claude also tries "[comp company] acquisition deal multiples." The results are appended to `/tmp/tear-sheet/ma-activity.csv`, the file that already holds the company's own acquisitions and divestitures. Each precedent deal is marked with `type=precedent` so that it can be told apart from the company's own deals.